# Worked example: one release, three hosts, in Cowork

Priya uses Cowork on her computer, where Claude runs shell commands in a virtual machine (VM). She's on an individual plan whose **Which sites to allow** setting is **Standard download sites only**, and she has entered her other hosts under **Add a website**. Her release involves a repository on AWS CodeCommit, an npm package and an SSH server that she maintains.

She starts with the repository, whose remote uses SSH. Priya gives Claude the `https://` URL to use instead. From January 4, 2027, Cowork shell commands might fail to connect to servers that offer nothing but finite field Diffie-Hellman key exchange or DSA keys, and for AWS CodeCommit and Azure DevOps repositories the fix is to avoid SSH remotes in tasks.

Her own SSH server turns out to support only those older methods, so she updates its settings. Before the restart she runs:

```bash
sshd -t
```

She does this first because the server won't come back up if its settings include something that it doesn't support.

The package is last. Under her setting, `registry.npmjs.org` is download-only inside a task: installs and `npm audit` work, but a publish attempt shows `403 Package registry is download-only`. Priya asks Claude to make the package changes in a folder that she connected to the task. She then opens a terminal on her own computer, goes to that folder, reviews what Claude changed and runs the publish command herself. A `git push` to `github.com` would take the same route: review, commit and push from her own terminal. With **Any website** selected, those uploads wouldn't be blocked.